**Meeting minutes: which of our Claude workloads move to Message Batches?**

*Background.* The Message Batches API (`POST /v1/messages/batches`) handles Messages API requests asynchronously and reduces the cost of all token usage by 50% relative to standard prices. A caller submits requests, polls for completion and retrieves results afterwards. The group reviewed four workloads against that model.

**1. Live chat widget.** Stays on ordinary Messages API calls. The widget shows text as it arrives, and streaming is unavailable in batches because a batch request can't set `stream`. Dana pointed out that the Anthropic Python SDK reflects this by typing a batch request's `params` as `MessageCreateParamsNonStreaming`.

**2. Captions for 130,000 product photos.** Approved. Vision is among the Messages API features that batches support, along with tools and caching. One batch holds at most 100,000 requests or 256 MB, so the work must be divided. Omar will measure the request sizes, since the 256 MB ceiling may call for more than the two batches that the request count alone requires.

**3. Nightly data extraction with tools.** Approved after an edit. Tool use carries over, but the current requests set `speed` and `fallbacks`, and a batch request can set neither. Both fields will be removed from the batch version.

**4. Agent that uses async tools.** Rejected. Batch requests can't use async tools, meaning the wait tool or `status` on a `tool_result`.

*Action item.* Lee will add the full list of exclusions to the team wiki: `stream`, `speed`, `fallbacks`, `max_tokens: 0` and async tools.